Claude had been reading haul-truck rosters from a quarry's internal server until IT began inspecting outbound traffic at the site gateway. The running deployment now logs `certificate signed by unknown authority`, and the developer assumes that he must reinstall.

In a Claude Enterprise MCP tunnel, this error in the tunnel client's log is resolved in the forward proxy setup. A forward proxy is a gateway like the quarry's, which outbound connections pass through. He starts at **Choose what the forward proxy inspects** and works onward. On reaching **Continue the deployment**, he picks the case for a running stack.

The same message can also come from the setup component, which logs `init failed` with the cause. That situation begins at the same step but uses the case for a failed setup.